CiteLLM, a connector for Claude that cites the sources of answers about PDFs, supports reviewing in batches. Its listing says that a user can review up to 20 PDFs and 100 answers at once and can approve or flag each answer. For an audit trail, the user can export either a highlighted PDF or an evidence report.